Deciding which actions need a person's sign-off and which can proceed unprompted is the job of permission modes, allow and deny rules, and hooks. Together these three controls let a user set the limits within which Claude Code, Anthropic's coding tool, is designed to operate, determining what runs with approval and what runs without it.